Where the retry runs is what separates Claude Platform's two options for moving a stream to another model once a safety classifier has refused it. If the API does the retrying, the option is server-side fallback. If the SDK does it, the option is client-side fallback. An app built on Claude Haiku 5.5 has only the SDK route, since the server-side option isn't available for that model, and even the SDK route covers only some in-stream refusals there.